Must every Claude Managed Agents agent have a private vault to be told apart on an MCP server? No. If three agents use one vault, Anthropic signs grants with three different agent IDs and obtains a separate access token for each agent. That works because the stored credential describes the destination server and not the agent calling it. The credential in question has type `wag`, from workload authorization grants, a by-request beta on the Claude API.